`jp` and `au` are examples of regional prefixes on Claude model IDs in Amazon Bedrock's `bedrock-runtime` endpoint. Each regional prefix is named for the geography it routes through: `jp` for Japan, `au` for Australia. Only one prefix works differently, `global`, which selects the global endpoint and its dynamic routing. Any prefix other than `global` points to a regional endpoint. The endpoint types on offer vary from one Claude model to another, so confirm that a model takes a given prefix before putting it in a request.